**An installer that never reaches the user**

Priya maintains a label-printing utility and has built an interactive panel that renders inside Claude. She wants a button that hands customers her setup program so that they don't have to search her website for it.

Her panel is an MCP App, the interactive UI of an MCP server, and it saves files by calling `app.downloadFile` from `@modelcontextprotocol/ext-apps` 1.1.2 or later. That call can't deliver the installer. Claude checks how each file's name ends, and it refuses any file whose extension is on its blocked list. The list covers programs, installers, shortcuts, and some script types.

The saved name comes from the last path segment of the item's `uri`, so a `uri` such as `file:///setup.exe` is refused. Priya can still use `app.downloadFile` for exports such as a CSV file or an image, which Claude saves after the user confirms.